Before launch, a QA engineer for a plant nursery's care-advice service needs a repeatable way to prove that each route to Claude labels requests with the right garden center.

The labels are Claude API user profile IDs (`uprof_` values that identify an end customer), and the API's error behavior provides the test. A malformed or unrecognized ID is rejected with a `400`. A request with no ID raises no such error and simply isn't attributed to any end customer.

For each code path, send the same request twice: once with a deliberately bad ID such as `not-a-profile`, and once with a real one. When the first returns `400` and the second succeeds, the API is reading the ID on that path. When the request with `not-a-profile` succeeds, the API isn't reading the ID there, and that route needs fixing.